**`classifier_category` on older Claude Code versions**

`classifier_category` names the policy or built-in rule behind an auto mode classifier block on Claude Code's `claude_code.tool_decision` OpenTelemetry event. It needs `OTEL_LOG_TOOL_DETAILS=1` and v2.1.301 or later, but early versions left it out in two additional cases. Before v2.1.302, the attribute was absent on any block that server-side classifier review decided. Before v2.1.323, it was absent on blocks that named a policy.